The marketing analytics lead at a subscription meal company keeps customer records in Salesforce and the rest of the company's data in Snowflake, and she doubts that an AI agent would give good answers while that data is messy. Accelerize360 Inc works with both systems: it is a Salesforce and Snowflake consultancy, listed as a Select-tier service partner on the Claude Marketplace. Its listing says it helps businesses harness trusted data and strengthen customer relationships, with work spanning data innovation, customer segmentation and AI agents built on reliable data. For a team that wants better segments first and agents later, both tasks are named in what Accelerize360 offers.